Researchers who depended on two older Claude models were offered a way to ask for ongoing access on February 19, 2026: the External Researcher Access Program. For others, the advice was Claude Sonnet 4.6 in place of the retired Sonnet model and Claude Haiku 4.5 in place of the retired Haiku model. The Sonnet model, which now failed on every request, was Claude Sonnet 3.7 (`claude-3-7-sonnet-20250219`). The Haiku model, which failed on the Claude API yet stayed on Amazon Bedrock and Google Cloud, was Claude Haiku 3.5 (`claude-3-5-haiku-20241022`).